Marcus, an operations analyst, has a flat list of worries about a plan and no clear way to say who handles which. One model to study is the risk part of `hiring_decision.md`, the sample report in the Claude Agent SDK chief of staff agent example in anthropics/claude-cookbooks, whose data describes the fictional TechStart Inc. It sorts eight risks into financial, operational and market categories and gives each an impact level, a probability and a mitigation. Management bandwidth, for instance, is rated Impact: MEDIUM, Probability: 60%, mitigated by hiring an Engineering Manager before or alongside the engineers. A closing dashboard gives each category an overall level, priority actions and an owner. Financial is MEDIUM-HIGH (revenue tracking, Series B prep; CFO), operational is MEDIUM (management hiring, onboarding; VPE), and market is MEDIUM (competitive analysis, retention; CEO/VPE).